**`decode-token` works in my wrapper but not in my checkout hook**

*Copied this from my session wrapper into `checkout` on a Claude Code self-hosted runner. It fails. Why?*

```bash
"$CLAUDE_RUNNER_CLAUDE_BIN" self-hosted-runner decode-token
```

`CLAUDE_RUNNER_CLAUDE_BIN`, the path to the runner's own binary, isn't set in the `checkout` lifecycle hook's environment, so that wrapper-script pattern can't run there. To authenticate git from `checkout`, verify `CLAUDE_CODE_SESSION_ACCESS_TOKEN` with a standard JWT library against the JWKS endpoint under `CLAUDE_RUNNER_API_BASE_URL` and issue a short-lived clone credential, or rely on the host's existing git authentication. Verifying the token behind a self-hosted Agent Proxy requires a runner that registers directly. The feature is in public beta on Team and Enterprise plans.